The group controller of a parent company with two subsidiaries spots three problems in a draft: a loan due in nine months sits with long-term obligations, receivables are shown at full value, and sales between the subsidiaries inflate the totals. The financial-statements skill in Anthropic's knowledge-work-plugins finance plugin lists six reclassifications, and the first three answer these. Current/non-current reclassification moves long-term debt maturing within 12 months to current, so the loan shifts. Contra account netting nets allowances against gross receivables and accumulated depreciation against gross assets, producing the "net" lines in the skill's balance sheet format. Intercompany elimination removes intercompany balances and transactions in consolidation, which takes out the internal sales. The skill notes that it does not provide financial advice and that statements need review by qualified professionals.